**The full eval and what leaves it**

The full eval is given to every configuration (a combination of Claude model, effort and thinking) that remains after the quick first pass of a latency sweep. Three kinds move on from it. One is the best configuration within the cost limit per task. Another is the best at no more than today's cost, where that is a different configuration. The third is any configuration tied with either, meaning the chosen test for a difference in seconds can't separate them.